A restaurant-reservation platform lets support staff untick parts of the host assistant's setup before starting a test chat. Some combinations fail with a 400, and the developer wants to block them in the interface.

The tests run on Claude Managed Agents using `agent_with_overrides`, which alters an agent's configuration for one session. There, `null` (or `[]` for lists) clears a field, and three clearing attempts are rejected with 400:

1. `model: null` always fails, with `agent_model_required`.
2. Clearing `tools` fails while the session's effective `skills`, meaning the value after inheritance and overrides, is non-empty, because skills require the `read` tool.
3. Clearing `mcp_servers` fails while the effective `tools` still has an `mcp_toolset` referencing one of the agent's servers.

So the interface should never offer an empty model, should clear skills when tools are unticked, and should send a `tools` list without those toolsets when MCP servers are unticked.